**Reading guide: studying the SDK workers before writing your own**

Self-hosted Claude Managed Agents (beta) offers ready-made workers in the `ant` CLI and in the Python, TypeScript and Go SDKs. A developer who wants more control can instead call the Environments Work endpoints directly. Developers on Claude Models on Google Cloud (Anthropic managed) take this route in place of the CLI or SDK worker. Either way, the custom program has to do what the SDK workers do, and their code is the reference.

**Where to look.** All three repositories belong to `anthropics` on GitHub:

| Language | Repository | Directory |
| --- | --- | --- |
| Python | `anthropic-sdk-python` | `src/anthropic/lib/environments` |
| TypeScript | `anthropic-sdk-typescript` | `src/lib/environments` |
| Go | `anthropic-sdk-go` | `lib/environments` |

**What to look for.** Pick the language you read most easily and follow one work item, the unit a worker claims from the queue, through its life. Locate the code for each of these duties:

1. Acknowledging the work item.
2. Sending heartbeats.
3. Downloading the agent's skills.
4. Running tool calls, restricted to those that the session's permission policy allows.
5. Returning each result as an event, either `user.tool_result` or `user.custom_tool_result`.
6. Stopping the item at the end.

Give the fourth step close attention, since your worker must apply the same restriction and execute nothing that the permission policy doesn't allow.

These six duties are not the complete job. The SDK workers do them among other things, so note any further behavior you find in the code and decide how your implementation will cover it.